**How to set up and triage a scan with the NightVision plugin for Claude**

These steps cover a DAST (Dynamic Application Security Testing) scan of a web application, using the NightVision plugin from the Claude plugin marketplace.

1. Install the NightVision CLI and authenticate with your API token. Both come before any prompt to the plugin.

2. Ask for a scan in plain language, for example: "Set up a NightVision scan for my web app at https://myapp.com". Setting up scans is the job of the Scan Configuration skill, which helps create targets and manage projects.

3. Configure authentication for the scan. Scan Configuration offers three methods: Playwright, headers or cookies.

4. Refine what the scan covers. The skill helps record HTTP traffic for complex workflows, and it helps define scope exclusions for anything that should stay out of the scan.

5. Once results exist, prompt: "Triage the results from my latest NightVision scan". The Scan Triage skill interprets results from the ZAP and Nuclei engines, in either SARIF or CSV format, and uses Code Traceback annotations to pinpoint the vulnerable code.

6. Validate the findings and review the fixes. Scan Triage constructs curl commands for validation and suggests remediations for issues like SQL injection, XSS, SSRF and more.